Junior developer Noor wants her notebook to tell her plainly whether it reached the database behind her Claude chatbot. The Claude Cookbook tutorial "How to build a RAG system using Claude and MongoDB" (March 2024) wraps the connection in a Python function built on PyMongo, the Python toolkit for MongoDB:

```python
import pymongo

def get_mongo_client(mongo_uri):
    try:
        client = pymongo.MongoClient(mongo_uri)
        print("Connection to MongoDB successful")
        return client
    except pymongo.errors.ConnectionFailure as e:
        print(f"Connection failed: {e}")
        return None

mongo_client = get_mongo_client(mongo_uri)
db = mongo_client["tech_news"]
collection = db["hacker_noon_tech_news"]
```

The argument `mongo_uri` is the MongoDB Atlas cluster's URI. On success the function returns the `MongoClient`. If `pymongo.errors.ConnectionFailure` is raised, it prints the error and returns `None` in place of a client. The last two lines select the `tech_news` database and its `hacker_noon_tech_news` collection.